Imagine a deployment job updating a webhook endpoint's `url` at the moment a colleague creates a new endpoint for the same organization. One of the two can be refused, since the organization's endpoints were modified while it ran, and whoever sent the refused request should send it again. The status for this collision is `409`, returned by the organization webhooks API (`/v1/organizations/webhooks`), a beta part of the Admin API on the Claude API.